During review of a config for a mapping company's tile-checking agents, someone notices that the login provider's issuer URL is the same one every other customer of that provider uses. The draft also has a wildcard group and a `default_role`.

When an identity provider shares one `issuer_url` across all customers, the `roles` entries are the only thing keeping outsiders off a self-hosted Claude Managed Agents server with single sign-on. The `auth.issuers` entry needs these changes:

- Point `groups_claim` at a claim whose values only the company's own callers hold.
- List each value as a quoted `group`, without `*` or `?`.
- Delete all other `roles` entries.
- Leave `default_role` unset.

For GitHub Actions, with a placeholder value:

```yaml
groups_claim: repository_owner_id
roles:
  - group: "12345678"
    role: user
```

One exception applies. If the company's own authorization service replaces the built-in roles, the server ignores `roles`, and that service must refuse outsiders.